**Q: I want my coding agent to actually look at proof before it declares a test green. Does Anthropic's cwc-long-running-agents repo have anything for that?**

It has a pair of Claude Code hooks for this purpose. In anthropics/cwc-long-running-agents, `.claude/hooks/track-read.sh` and `verify-gate.sh` work together to deny marking a test as passing until evidence has been Read. Evidence here means something like a screenshot or a console log. If the agent has not opened such evidence, the attempt to mark the test passing is denied. The gate guards a results file that you create in your project, named `test-results.json` by default, and it tracks evidence per session, not per test.